Three reviewers left margin notes all over Amara's product launch deck and the accompanying press release. She has started copying each note into a list by hand so that Claude can help her sort the feedback.

The Google Drive connector can spare her the copying. Claude can read the comments in a Google Doc, Sheet, or Slides file through the connector, and the way to get that is to ask about the comments in her message. With Google Drive turned on in the conversation, Amara might write: "Read the comments in the launch deck and group them by reviewer." A second message can ask about the comments in the press release.

Mentioning the comments is the step that matters. Her deck is a Google Slides file and the release is a Google Doc, so both are among the types this covers.